`Prober` is the class an app instantiates to initialize the Zoom Probe SDK, the first step of the lifecycle described by the probe-sdk skill in the Zoom plugin for Claude. A second class, `Reporter`, may be created in the same step, but it is optional and serves standalone feature or basic reports.

```js
const prober = new Prober()
const reporter = new Reporter() // optional
```